Some subagents need a context of their own yet can finish their work from a single brief and hand back a result. Anthropic's single-agent-loop-kit retains such a subagent but leaves the conversation with the main agent, which invokes it in one bounded call as it would any tool. What comes back is structured, and the subagent has no voice of its own. Being reached through a tool call already does not change the outcome: the kit's audit labels it `as-tool`.